# How to make a rule stick in Claude Tag

These steps are for a Slack channel where Claude Tag should follow the same rule every time. Claude Tag stores such rules in the channel's memory, a set of notes it reads while working there.

**1. State the rule as something to remember.** Claude chooses what to save, so a passing comment may not be kept. Ask for permanence directly:

```text
@Claude remember for this channel: changes go to acme/data-pipeline, never acme/website, and run the lint check before opening any pull request.
```

**2. Keep it brief.** A long entry crowds out the other notes. Memory suits stable facts and works poorly as a running log of events. If the rule is really a runbook, style guide, or review checklist, link it in the channel or store it in a repository Claude can read, and don't restate its contents in memory.

**3. Name the details when they come from a document.** Attach the file and say which parts to remember. Claude saves the details you named. It doesn't save the file.

**4. Confirm what was saved.** Ask for a listing in the same channel:

```text
@Claude what do you remember about this channel?
```

If an entry is wrong or stale, tell Claude to update it or forget it.

**5. Record corrections.** After you correct something, have Claude write down the fix so that it becomes a standing one instead of a one-time repair:

```text
@Claude Update your memory for this channel so this doesn't happen again
```